`client.beta.messages.toolRunner()` is a method in the beta namespace of the Anthropic TypeScript SDK that runs tools in the Messages API. When the chosen model generates inputs for a tool, the method passes them into the right tool and then passes the tool's result back to the model. The input of each tool can be described with either a Zod schema or a JSON Schema.